**Ruby tool runner: working example of caching tool output?**

Drive the Claude Ruby SDK's tool runner (beta) one turn at a time with `next_message`, stopping if it returns nil. After each turn, take the last message and confirm that its role is `:user` and its content is an Array. Set `cache_control`, the prompt caching marker, on every `:tool_result` block. End the loop when the stop reason is anything other than `:tool_use`. Below, `runner` comes from `client.beta.messages.tool_runner(...)`.

```ruby
loop do
  message = runner.next_message
  break unless message

  tool_results_message = runner.params[:messages].last

  if tool_results_message && tool_results_message[:role] == :user && tool_results_message[:content].is_a?(Array)
    tool_results_message[:content].each do |block|
      if block[:type] == :tool_result
        block[:cache_control] = {type: "ephemeral"}
      end
    end
  end

  puts message.content
  break if message.stop_reason != :tool_use
end
```